**Extension key for MCP tasks? And which options go inside it?**

The key is `io.modelcontextprotocol/tasks`, and nothing goes inside it. SEP-2663 (created 2026-04-27), which defines the Tasks extension for the Model Context Protocol, specifies no extension-specific settings. An empty object is how a client or a server indicates support in its capabilities:

```json
{
  "extensions": {
    "io.modelcontextprotocol/tasks": {}
  }
}
```

Tasks let a server answer a request with a handle that the client polls for the eventual result. The absence of settings describes the design as accepted in SEP-2663, which is now a historical record. The current MCP specification is the authority on any later change.